Remote MCP servers are servers that various companies have deployed and that developers can connect Claude to. The connection goes through the Anthropic MCP connector API, which is part of the Claude API. MCP is the protocol these servers use to expose services and tools. Several companies run such servers, so a developer building on the Claude Platform can connect to an existing deployment operated by a third party.